**Building a progress display for a workflow run**

A progress view for a workflow run in the Claude Managed Agents beta needs an ID to track, a title, and a list of stages. One event supplies all three at the moment the agent starts the run, which is the background execution of the agent's multi-agent program. Its `workflow_run_id` identifies the run, `name` and `description` label it, and `phases` lists the declared stages with an `id`, `name`, and `description` apiece. That event is `workflow_run.created`, and from then on the client treats the run as open.